The knockout check is the stage of the ip-legal `/clearance` skill, in Anthropic's claude-for-legal repository, that runs before any database search. It tests a proposed trademark for intrinsic problems that kill a mark regardless of prior registrations. Eight bars are covered: generic; descriptive; deceptive or deceptively misdescriptive; primarily geographically descriptive or deceptive; primarily merely a surname; false connection; prohibited matter; and functional, which applies to design marks and trade dress. The skill's output is a first-pass triage, not a clearance opinion.